**Artifacts that email invitations don't support**

Email invitations for Claude artifacts, in beta on Pro, Max, Ultra, Team and Enterprise plans, don't work for every artifact. Two kinds can't be shared this way. The first is artifacts that connect to other websites. The second is artifacts with an uploaded file that is still being checked or that didn't pass the check. When one of these cases applies, the artifact's "Share" menu tells you.